A backend developer at a game studio charts daily Claude API spending, but his bars look short. His code takes only the first number it finds for each day and ignores the rest.

The response from the Cost API (`cost_report`), in Anthropic's Admin API, is nested. Its `data` list holds time buckets, one per day, and each bucket has a `starting_at` timestamp and a `results` list. The Claude Cookbook's Python example gets a day's cost by summing `amount` across all results in the bucket, and it takes the date from the first ten characters of `starting_at`. In condensed form, with `response` as the parsed JSON:

```python
for bucket in response["data"]:
    date = bucket["starting_at"][:10]
    bucket_cost = 0
    for result in bucket["results"]:
        bucket_cost += float(result.get("amount", 0))
    print(date, bucket_cost / 100)
```

`amount` may be a string and is in minor units, hence `float` and the division by 100. The full example also falls back to 0 when conversion fails.